A parking-garage operator's deploy script has a home-made test: save the agent's per-tool settings, fetch the agent, and pass if every setting appears. The test is green, but the tool that changes hourly rates ignores its setting.

The test proves too little for MCP tools in Claude Managed Agents on Amazon Bedrock (beta). An entry in an MCP toolset's `configs` (C#, Go: `Configs`) whose name matches no tool is accepted without an error and still shows when the agent is read back. Meanwhile the real tool follows the toolset's `default_config` (Java, PHP: `defaultConfig`; C#, Go: `DefaultConfig`).

A better test compares each entry's name with the tool list of the AgentCore Gateway, the AWS service that supplies the agent's MCP tools. Names there take the form `<target>___<tool>`, with three underscores, and each entry must match one exactly.